Because the Cowork UI shows commands and skills together as one "Skills" concept, an author building a new plugin is told to write `skills/*/SKILL.md` files. One case justifies the older approach: a specific need for a single file that supports `$ARGUMENTS` or `$1` substitution and runs bash inline. That older approach remains functional, and the create-cowork-plugin skill in Anthropic's knowledge-work-plugins repository documents it as "Commands (Legacy)", the `commands/` format.